**Handoff message to the new owner of a Claude Fable 5.1 service**

Hi Priya,

You are taking over the document-summarization service on Monday. It calls Claude Fable 5.1 through the Claude API with the model ID `claude-fable-5-1`. Three requests are likely to reach you in the first month, and each has a page that settles it.

Finance will want to know whether the bill can shrink. Base rates for Claude Fable 5.1 are $10 per million input tokens and $50 per million output tokens, and the Batch API takes 50% off both. Send them the Claude Platform Pricing page, https://platform.claude.com/docs/en/about-claude/pricing, because the complete list there carries the batch discounts and the prompt caching rates. Remind them that cache read pricing varies from model to model, so a number copied from another team's spreadsheet may be wrong for us.

Someone on the platform team keeps asking about aliases and pinned snapshots. I stopped answering from memory. "Model IDs and versioning" describes how both work, and how model IDs work in general: https://platform.claude.com/docs/en/about-claude/models/model-ids-and-versions.

Your manager will ask how long we can stay on this model. Claude Fable 5.1 is marked Active (legacy), and its retirement is not sooner than September 1, 2027. Treat that date as the earliest possible retirement, and do not report it as a scheduled shutdown. Lifecycle status and retirement commitments are kept on "Model deprecations", https://platform.claude.com/docs/en/about-claude/model-deprecations. Claude Fable 5.2 is the current Fable model, priced at $8 input and $40 output per million tokens, if you want to start comparing.

Marcus